**I figured the API would save any address I give an organization webhook and only complain later, when deliveries fail. True?**

No, the address is checked when you send the request. In the organization webhooks beta on the Claude API, a request whose `url` doesn't meet the rules for endpoint fields is rejected with a `400`. Read the error message, since it says what's wrong. You send `url` when you create an endpoint with `POST /v1/organizations/webhooks`, and you can change it with `POST /v1/organizations/webhooks/{webhook_endpoint_id}`.

An accepted URL can still run into trouble afterward. Anthropic disables an endpoint that returns a redirect (`3xx`), resolves to a non-public IP address, or keeps failing deliveries.